After a run, a piano-tuning service's agent seems to have forgotten that one customer owns an upright, not a grand. The developer is unsure whether the agent changed its saved notes, whether the customer file was attached, or where the visit schedule was written.

One tab answers all three questions. In the Console session viewer for Claude Managed Agents, which Developers and Admins open from the Console sidebar via **Managed Agents** and **Sessions**, pressing `d` toggles the Inspector side panel. Its **Resources** tab shows:

- mounted files
- repos
- memory stores, with per-session memory changes
- files in `/mnt/session/outputs`
- skills under `/workspace/skills`

She checks the memory changes for that session to see whether the piano note was edited, confirms the customer file among the mounted files, and looks for the schedule in `/mnt/session/outputs`.